**Letting employees sign in to Claude with their Okta accounts**

A company that manages its staff identities in Okta can have people reach Claude through that same login. This option is open to organizations on a Team plan or an Enterprise plan, and also to Console organizations, provided the Console organization has a parent organization. A Console admin should therefore confirm that a parent organization exists before starting. The arrangement is Claude's single sign-on (SSO) setup with Okta as the identity provider.